**Steps 1 and 2 of the first `hillclimb` search**

The first `hillclimb` search that Anthropic ran with the Claude API skill on tau2-bench retail (September 6, 2026) began with Claude Opus 5 at default effort, costing $0.142 USD a task. Step 1 set effort to `low`, bringing the cost to $0.119 USD, 17% cheaper; usage data showed output tokens down 34% while calls stayed flat. Step 2 moved to Claude Sonnet 5 at `low`, which passed 75.4% at $0.055 USD, 61% below the start. Those two steps produced the search's savings. Both are earlier Claude models, and prompt caching was on.